**When did Anthropic first launch structured outputs, and which Claude models could use it at the start?**

Anthropic announced structured outputs on the Claude Developer Platform on November 14, 2025. The feature, which makes API responses match a developer's JSON schemas or tool definitions, arrived as a public beta. Two models supported it at launch: Claude Sonnet 4.5 and Claude Opus 4.1. Claude Haiku 4.5 was not part of the initial beta. The November 14 announcement described Haiku 4.5 support as coming soon, and Anthropic later reported it available in an update dated December 4, 2025.